**Q: Doesn't Anthropic's legal team just run every contract type through Claude the same way? And what's the time saving?**

Not quite. Anthropic's legal team also writes skills for Claude that streamline review of specific document types, such as NDAs and third-party vendor agreements. These skills belong to the team's contract redlining workflow, in which Claude compares document versions, highlights the changes, and recommends language from the company's commercial playbook. On time saved, Anthropic reports in its guide "How Anthropic's Legal team uses Claude" that the workflow has reduced redlining from hours to minutes per agreement.